An amateur football league's app sends Claude the season rulebook, then standings that change weekly, then a fan's question. Whenever standings update, the developer sees the whole prompt processed from scratch and wants the rulebook spared.

Explicit block-level breakpoints in Claude prompt caching fit here. On the Messages API, placing `cache_control` directly on individual content blocks separates a prompt into different cacheable prefix sections, which is the choice when sections change at different frequencies. Mark the rulebook's last block and the standings' last block, and keep those markers in the same locations on every call.

The app's open-ended chat for coaches is a different case. For multi-turn conversations, start with automatic caching: one top-level field, written `cache_control={"type": "ephemeral"}` in the Python SDK's `client.messages.create`. It applies the breakpoint to the last cacheable block and moves it forward as the conversation grows.